**Q: Workflow runs happen in the background. How do I monitor one?**

In Claude Managed Agents (beta, header `managed-agents-2026-04-01`), a workflow run is the server's background execution of a program that the agent wrote to run many agents and combine their results. You can follow it at two levels.

For the run as a whole, watch the session's event stream, because run events arrive there. For detail on an individual agent, go to its session thread: each agent in the run works in a thread that you can list, read and stream. If one agent in a contract review needs a closer look, list the threads and read that agent's events. Workflow runs require the `multiagent_20261001` type, which isn't available on Amazon Bedrock.